CMEK attachment on Claude Platform is a permanent action. After a customer-managed key (CMEK), the key from your own key management service, is attached to a workspace, you can't detach it and you can't swap in another key. Using a different key requires creating a new workspace. One kind of change remains supported, which is rotating the key material within the same key.